A crossword-clue generator replays recorded HTTP traffic in its tests with `vcrpy`. After the move to the `anthropic` Python SDK 1.x, every import still succeeds, yet the recordings are never used for Claude calls.

The cause is the SDK's HTTP layer, which changed in 1.x from `httpx` to its maintained fork `httpx2`. `vcrpy` works by patching `httpx`, so it stops seeing the SDK's requests without raising an error. The same silent gap affects `respx`, `pytest-httpx`, Sentry's `httpx` integration and OpenTelemetry's `HTTPXClientInstrumentor`.

One call repairs all of them by making `import httpx` resolve to `httpx2` for the whole process:

```python
import httpx2

httpx2.alias_httpx()
```

It has to run before `httpx` or any of those libraries is imported. For instrumentation, that place is the top of the application's entry point. Under pytest, it is an early plugin that loads ahead of the mocking tools and test modules.